An online grocery company names all its CloudFormation stacks by a house convention. A developer edits the deploy command from the Claude Console to call the new stack `grocery-prod-storage`, and the template refuses it.

The stack builds customer-owned storage for Enterprise Frontier Safeguards (beta): an Amazon S3 bucket in the company's account for a workspace's Sealed Safety Data, plus its KMS key and IAM roles. The template accepts a single stack name:

```text
anthropic-storage-<RoleDigest>
```

`RoleDigest` is a 20-character value specific to this setup, and it is already in the command. The fix is to drop the rename and run the **Connect storage** dialog's deploy command as shown, since the company's values are filled in. When the deploy works, the command prints `Successfully created/updated stack` along with the stack's name.